**Routing loss and switch-triggered edits**

Routing loss and switch-triggered edits are the two findings that a model switch can produce under preserved thinking on the Claude API, where earlier `thinking` blocks are replayed with the conversation. Routing loss occurs when a turn goes to a model that cannot read those blocks, and the API reports `model_binding_mismatch`. A switch-triggered edit occurs when the harness changes earlier history because of the switch, for example by stripping thinking blocks, which is an ordinary prefix break. The harness is at fault only for the edit. Routing loss is a product decision about which model serves which turns.